Autocomplete shows hundreds of names, and the author of a campground-reservation backend in Rust cannot tell where the parameter structs for her Claude agent live. Claude Managed Agents (beta) in the `anthropic` crate follows a rule that narrows the search: a type sits in the module named after the resource whose method uses it, under `anthropic::types::beta`.

- `client.beta().environments()` pairs with `anthropic::types::beta::environments`, home of `EnvironmentCreateParams`.
- `client.beta().agents()` pairs with `anthropic::types::beta::agents`, which holds `AgentCreateParams` and toolset types such as `BetaManagedAgentsAgentToolset20260401Params`.
- `client.beta().vaults()` pairs with `anthropic::types::beta::vaults`.

The rule identifies the module, and the exact type or method name still has to be confirmed. For that she opens the crate's `api.md` or reads its source, instead of guessing at a likely name.